`ant beta:organization:users list --limit 10` returns at most ten members of an Anthropic organization, because `--limit` caps the results on this `ant` CLI command. The same holds for four more Claude Admin API lists: invites, workspaces, workspace members and API keys. These five are exceptions. On most `ant` list commands, `--limit` sets the page size and `--max-items` is the flag that caps the results.

```bash
ant beta:organization:users list --limit 10
ant beta:organization:invites list --limit 10
```